**Existing user profiles are linkable**

An existing user profile, meaning a record that the developer already keeps in their Claude organization for a customer, can be used for Linked billing without creating a new one. The exception is an archived profile, which can't be linked. Linking leaves the profile's ID as it was and preserves its usage history. Linked billing is the beta Claude API feature in which a customer approves the developer's OAuth app so that requests can be billed to the customer's Claude organization.